**Q: Sent `tasks/update`, got an empty success back, polled right away, and the task still says `input_required`. Server bug?**

Not necessarily, since this behavior is allowed. In SEP-2663, the MCP Tasks Extension proposal created 2026-04-27, a server MUST acknowledge a successful `tasks/update` with an empty result:

```typescript
type UpdateTaskResult = Result; // empty acknowledgement
```

That acknowledgement is eventually consistent. The server MAY accept your responses and return the ack before the task's observable status, as seen through `tasks/get` or `notifications/tasks`, reflects them. A poll sent immediately afterward can therefore still show the earlier status. Clients SHOULD keep observing the task until it reaches a terminal state and SHOULD track `inputRequests` keys to avoid answering twice. SEP-2663 records the accepted design, and the current MCP specification is authoritative.